**`project` and `workspace_id` client options**

The `project` and `workspace_id` options set the Google Cloud project and the workspace explicitly on the beta SDK client for Claude Models on Google Cloud (Anthropic managed). Either value overrides its environment variable.

| Language | Project | Workspace |
| --- | --- | --- |
| Python | `project` | `workspace_id` |
| TypeScript, PHP | `project` | `workspaceId` |
| Go | `Project` | `WorkspaceID` |
| Java | `.project()` | `.workspaceId()` |
| Rust | `.project()` | `.workspace_id()` |
| C# | `GoogleCloudClientOptions.Project` | `GoogleCloudClientOptions.WorkspaceId` |

In Python:

```python
from anthropic import AnthropicGoogleCloud

client = AnthropicGoogleCloud(
    project="my-project-id",
    workspace_id="wrkspc_01AbCdEf23GhIj",
)
```